**Q: On Claude Enterprise a CMEK enables Access Transparency "for the whole organization". I read that as the whole company, parent org included. Correct?**

That reading is too broad. When attaching a customer-managed encryption key (CMEK) turns on Access Transparency, the record of Anthropic personnel accessing your data, the effect stays inside the organization where the key was attached. Other organizations under the same parent organization don't get Access Transparency from it.

Suppose a parent organization holds a sales organization and an engineering organization, and engineering attaches a key. On Claude Enterprise, Access Transparency turns on across engineering, excluding content in claude.ai, and the attachment does nothing for sales. The boundary holds on the other platforms too: on Claude Platform, for example, the feature turns on only for the key's workspace.